Deciding whether a feature needs a Privacy Impact Assessment (PIA) takes more than the team's own rule. Besides consulting the house trigger criteria saved in the config CLAUDE.md, Claude is instructed to look up which mandatory-assessment triggers are currently in force for every regime that applies to the team. The named regimes are GDPR and UK GDPR (DPIA triggers), CCPA/CPRA (risk-assessment triggers), other US states (data-protection assessment triggers), and sectoral regimes. This double check is Step 0 of pia-generation, a skill in the privacy-legal plugin of Anthropic's claude-for-legal repository.